Devon coordinates helpers at a community garden and is staring at an empty message box. He knows his paperwork is a mess but cannot decide how to ask Claude for help with it.

The example prompt in Claude Academy's volunteer management use case offers a structure to copy. It opens with the organization and its problem: a nonprofit offering tutoring and reading programs to elementary students, with 45 volunteers, outdated role descriptions, inconsistent onboarding and records in scattered spreadsheets. It then asks for "a complete volunteer program infrastructure" and itemizes four deliverables:

- role descriptions
- an onboarding system
- communication templates
- a tracking system

Under each heading the prompt lists the specific items wanted, such as a welcome packet or hours reporting. Devon can write his request to Claude the same way: who the garden serves, what is broken, and then the four deliverables with his own items beneath them.